For a mobile app that helps teachers plan lessons with an agent, Sofia must decide how many choice buttons to lay out under each of Claude's questions and what text goes on them.

The Claude Agent SDK sets the bounds. Claude asks clarifying questions through the `AskUserQuestion` tool, and in that tool's input each question has an `options` field: an array of 2-4 choices. Every choice has a `label` and a `description`:

```json
"options": [
  { "label": "Summary", "description": "Brief overview of key points" },
  { "label": "Detailed", "description": "Full explanation with examples" }
]
```

Sofia can design for two to four buttons, with the `label` as the title and the `description` below it. In TypeScript, an option can also have an optional `preview` field for a visual mockup. Claude generates previews only when `toolConfig.askUserQuestion.previewFormat` is set, and her code should check for `undefined` before rendering one.